**Q: A lot of my students speak with accents from all over. Does the Amira reading tutor cope with that, and has it heard enough kids read to be any good at it?**

A: Anthropic's case study on Amira Learning says that Amira, the company's AI reading assessment and tutoring technology, listens to and understands students with any accent or dialect. On volume, the case study reports that Amira has listened to more than 10 billion words read aloud worldwide. Both points appear among the things Amira does with Claude's assistance, and they are the case study's claims about the product.